A commercial greenhouse operator runs a Claude agent that checks climate readings and adjusts vents in a long loop. The developer wants a dashboard alert for when repeated input stops getting its discount, but has no idea where to draw the line.

The metric is the share of input read from the prompt cache, the stored prefix billed at a lower rate. About 80% makes a sensible alert level, since a loop below that likely has something breaking the cache.

Anthropic's measurements, which are internal and directional, give reference points above it. Across a full day of real traffic, agent loops read a median 84% of their input from the cache. The top 10% read 94% or more, whether or not they were coding agents. Deep in a task, a well-built loop pays full price on under 1% of its input.